**Design note: protecting files and reporting refusals in a text editor tool backend**

*Context.* Our Python service executes commands for Claude's text editor tool (`str_replace_based_edit_tool`), a client-side tool with access to the local filesystem. This note records how it guards files and what it tells Claude when a command can't proceed.

*Backups.* Files are copied before Claude may edit them, with important and production code as the priority. The backup directory is located outside the directories that Claude can edit. The helper is:

```python
def backup_file(file_path, backup_dir):
    backup_name = f"{uuid.uuid4()}-{os.path.basename(file_path)}"
    if os.path.exists(file_path):
        return shutil.copy(file_path, os.path.join(backup_dir, backup_name))
    return None
```

The `uuid.uuid4()` prefix keeps each backup name unique. A `None` return value means that no file existed at the path.

*Writes.* For `str_replace`, the command that substitutes one piece of text for another, the edited content is saved through `open(file_path, "w", encoding="utf-8", errors="replace")`. With that last argument, invalid Unicode is stored as `?`. We accept the substitution because a failure in the middle of this write would leave an empty file.

*Error reporting.* Every failed command is answered in a `user` message holding a `tool_result` block with the originating `tool_use_id`, an explanatory `content` string and `"is_error": true`. Two messages relate to file safety:

| Situation | `content` |
| --- | --- |
| Permission issue when creating, reading or modifying a file (a blocked write here) | Error: Permission denied. Cannot write to file. |
| `str_replace` text found at multiple locations | Error: Found 3 matches for replacement text. Please provide more context to make a unique match. |

The number in the second message reflects how many matches were actually found.